A user who wants Claude to see sleep data but not body measurements can make that choice type by type. The selection happens on the standard iOS Health permissions screen, which appears when health access is requested in Claude for iOS, a beta capability for US users on Pro, Max, and Ultra plans. This sets health apart from permissions like Location or Calendar. To share more or fewer data types later, the path to follow is Settings > Health > Data Access & Devices > Claude.